Input parameters for a custom tool in the TypeScript Agent SDK are declared as a shape of Zod fields such as `{ query: z.string() }`, written with either Zod 3 or Zod 4. The code that does the work is an async function of the form `(args, extra) => Promise<CallToolResult>`, whose `args` type, `InferShape<Schema>`, follows from that shape. In `tool()`, the shape is the `inputSchema` argument (type `AnyZodRawShape`) and the function is the `handler` argument.

```typescript
tool(
  "search",
  "Search the web",
  { query: z.string() }, // inputSchema
  async ({ query }) => ({ content: [{ type: "text", text: `Results for: ${query}` }] }) // handler
);
```